**Handling failures when changing a workspace role**

Code that changes a member's workspace role through the Claude API should expect two kinds of failure. One kind is the set of general HTTP errors that any method can return. The other is the pair of specific codes listed for the Update Workspace Member endpoint, `POST /v1/organizations/workspaces/{workspace_id}/members/{user_id}`. To read one of those specific codes, look in the response body at the value of `error.details.error_code`.